In a US district where five schools share one email domain, two assistant principals and a network technician each mention at a meeting that they plan to apply for free staff access to Claude this week. The superintendent's office wonders whether three applications will move things faster.

Three won't work. For a Claude for Teachers organization, only one application can be open per email domain at a time. The district should coordinate before anyone visits claude.ai/k12districts so that the right person applies. That person should be an administrator who can accept the K-12 terms on behalf of all district staff. They must also be authorized to set up technology for the district and must use a district email address. If the application runs into problems, the district should contact Support.